**Do our users have to give up Claude Enterprise on their computers before we pilot Claude Desktop on a cloud provider?**

They don't. Claude Enterprise and Claude Desktop on 3P (Claude Desktop on a third-party provider such as Microsoft Foundry) can run side by side during the migration. Claude Desktop on 3P keeps its application data in a separate directory, which lets the two coexist on one computer.

The separation isn't total. The two share a few folders, such as `~/Claude/` and `~/.claude/`, so keep that overlap in mind while both are in use on the same machine.